Oluwaseun, an indie game developer, wants a Claude-powered shopkeeper character to speak aloud. He has been pasting voice identifiers from old notes into his script and cannot remember which one belongs to which name.

The Claude Cookbook's ElevenLabs voice assistant notebook looks them up in Python instead. With an `elevenlabs.ElevenLabs` client named `elevenlabs_client`, each model exposes `name` and `model_id`, and each voice exposes `name` and `voice_id`:

```python
for model in elevenlabs_client.models.list():
    print(f"{model.name}: {model.model_id}")

voices = elevenlabs_client.voices.search().voices
for voice in voices:
    print(f"{voice.name}: {voice.voice_id}")

selected_voice = voices[0]
VOICE_ID = selected_voice.voice_id
```

The notebook takes the first voice in the list for the assistant's responses. In its sample run that was Rachel, with ID `21m00Tcm4TlvDq8ikWAM`. The resulting `VOICE_ID` is passed to the later text-to-speech calls.